Three weeks into her first programming job, Amara keeps losing her place in an unfamiliar Ruby codebase. She cannot tell where a method is defined, what it is documented to do, or which arguments it takes, and she finds mistakes late.

Her team lead points her to the Ruby LSP plugin for Claude Code, built on Shopify's open-source Ruby LSP implementation. Five of its features match her complaints. Go-to-definition takes her to the place where a method is written. Hover documentation shows a symbol's docs. Code completion suggests how to finish what she is typing. Signature help shows a method's parameters. Diagnostics report problems in the code. With the plugin enabled, she can ask Claude Code in plain words, for example "go to the definition of this method."